**When Claude can't find work from an earlier conversation**

You may want Claude to pick up a draft or analysis that it produced in a previous chat, only to learn that it is unable to search your past chats. There are two ways forward. One is to copy the material and paste it into the current conversation. The other is to open your settings and enable the option named "Search and reference chats."